**A 400 error with computer use or browser use on Claude Sonnet 5.6**

A request to Claude Sonnet 5.6 that contains a computer use or browser use toolset fails with a 400 error if it also sends the beta header `fine-grained-tool-streaming-2025-05-14`. Code carried over from Claude Haiku 4.5, Claude Sonnet 4, or Claude Sonnet 4.5 might still include that header. The fix is to delete it and opt in tool by tool instead. Every user-defined tool that needs the behavior gets this field in its definition:

```json
{ "eager_input_streaming": true }
```